An agent built on the Claude API that searches the web, fetches pages, executes code, uses tool search or connects to MCP servers cannot have those requests counted ahead of time. The token counting method, `messages/count_tokens`, rejects these server tools and the MCP connector with `invalid_request_error`. The numbers are available after the call instead: the Messages API response states the tokens used in its `usage` object.